A sales engineer has two same-named projects in Claude Desktop on third-party (3P) after importing from claude.ai. Each holds memory notes, the files under a project's **Memory**, and both have a note with the same file name. He worries that combining them will overwrite the note in his current project.

**Merge into existing** copies the duplicate's memory notes into the existing project, where new tasks and scheduled tasks use them right away. When file names collide, the existing project keeps its own note. In Claude Desktop 20.12914.0 or later, the duplicate's note also comes over, under a new name such as `contact-2.md`.

Notes aren't copied on versions before 6.6395.0 or when the disk is nearly full.